The cache read price of Claude Fable 5.1 is 0.025x its input price ($0.25 against $10 USD per million tokens at launch), while its cache writes keep the standard multipliers. That makes a keep-alive request cheap: it is a `max_tokens: 0` call that re-reads an unchanged prefix to keep the 5-minute prompt cache warm. The extra charge for writing to the 1-hour cache is then the larger bill. Anthropic's measurements found one exception, 45-minute pauses, in which the keep-alive requests added up to more than that write premium.